**What fields go in an `mcp_tool_result` block?**

*Building a `messages` array by hand for the Claude beta Messages API. One turn needs an MCP tool's result. Which fields are mandatory?*

Two of them. In a request to POST `/v1/messages` on the beta API, an `mcp_tool_result` content block needs `type: "mcp_tool_result"` and a `tool_use_id` string. The rest is optional: `content` carries the result itself, `is_error` is a boolean, and `cache_control` is also accepted.

```json
{
  "type": "mcp_tool_result",
  "tool_use_id": "<tool use id>",
  "content": "3 open tickets found",
  "is_error": false
}
```

If you drop `content` and `is_error` from that example, the block still has everything that the schema requires.